There is no need to stack several beta values to get a cheaper retry after Claude refuses a Messages API request. A single header suffices for fallback credit, provided the serving platform lists it. The candidates combine one of two prefixes with one of two dates, `2026-07-01` or `2026-06-01`. One prefix is `fallback-credit-`, listed on all supported platforms. The other is `server-side-fallback-`, listed for the Claude API, Claude Platform on AWS, Microsoft Foundry and Claude Models on Google Cloud (Anthropic managed).